**Q: Where do I download the meta-skill that lets Claude generate other Agent Skills? I can't find it, and I don't want malformed frontmatter.**

You can stop searching, because Claude doesn't need one. Claude models handle the Agent Skill format and structure natively, so neither a "writing skills" skill nor a special system prompt is required to get help with authoring. Ask Claude in plain language to create a Skill, and it generates properly structured content for `SKILL.md`, the Skill's main file, including appropriate frontmatter and the body. After finishing a piece of work together, for example, you can ask Claude to create a Skill that captures the pattern you just used. Review the draft afterward for unnecessary explanations, and test it with a fresh Claude instance that has the Skill loaded.